Two features at an interactive-fiction studio have the same complaint. The storytelling chat runs for hundreds of turns and simply needs to keep going. The studio's lore-checking agent has a narrower wish: drop the old wiki lookups, and leave the dialogue alone.

These call for different tools on the Claude API. Server-side compaction is the primary strategy for managing context in long-running conversations, and it suits most use cases, so the storytelling chat should start there.

Context editing is meant for specific scenarios that need finer control over which content is cleared, which describes the lore checker. It is in beta, requires the header `context-management-2025-06-27`, and offers two strategies. `clear_tool_uses_20250919` clears old tool results, and `clear_thinking_20251015` manages thinking blocks from earlier assistant turns. The lore checker would use the first one, since by default it clears only tool results.